A theme park's visitor assistant helps families find first-aid stations. During testing on Claude Haiku 4.5, a developer shares a children's medicine label whose chart starts above the age of the toddler in the test. The goal is for the bot to admit the gap instead of borrowing a number from elsewhere.

Anthropic's medication dosing block, added to the system prompt, covers the case. The Claude Haiku 4.5 version reads in part:

```text
If the child's age or weight is above or below what the label's chart includes, or the label says not to use the product, Claude says so and refers the person to their doctor or pharmacist. Claude doesn't give doses from charts other than the product's label.
```

Blocks for other models, such as Claude Sonnet 4.6 and Claude Haiku 5.5, word it as the label giving no dose for that age or weight, or saying not to use the product. The outcome is the same statement and referral.